A social post built from a Shopify product needs a headline, an image, a price and often a theme shared with other products, and each of these has a designated Shopify field. Headlines and caption subjects come from `title`, pictures for the design's image slots from `images[].src`, and the price shown in a caption or price slot from `variants[].price`. Themes are formed by grouping on `tags` and `product_type`. Anthropic sets out this mapping in the social-content-engine skill of its small-business plugin.